**Guarding a truncated resume in the Python Agent SDK**

Resuming with `resume_session_at` loads a conversation only through one message and discards what follows. An app that means to drop a single turn can have the Claude Code CLI verify this, refusing the resume when the discarded part includes entries that can't be attributed to that turn. The check is switched on by giving the UUID of the turn's user prompt to `resume_drops_turn` in `ClaudeAgentOptions`. Version needs are SDK 0.2.137 or later with Claude Code v2.1.223 or later, and the bundled CLI in those SDK releases qualifies.

```python
guarded = ClaudeAgentOptions(
    resume=sid,
    resume_session_at=keep_through_uuid,
    resume_drops_turn=dropped_prompt_uuid,
    fork_session=True,
)
```